A database engineer wants Claude Code to know that "migrations are append-only." Migration files sit in several services of the repository, though not in all of them, and she is deciding where to write the instruction.

Anthropic's June 18, 2026 article on steering Claude Code says a file-specific constraint like this fits best as a path-scoped rule: a markdown file in `.claude/rules/` whose `paths:` frontmatter lists the files it applies to, so it loads only when Claude reads them.

The alternative is a nested CLAUDE.md, which loads when Claude reads a file under its own subdirectory. Anthropic advises choosing the path-scoped rule instead when the instruction regards a cross-cutting concern or a file that appears in multiple (but not all) corners of the codebase. Her migrations match that description, so she lists their locations under `paths:`.